"Investment Opportunity" is the subject line to avoid in a first private equity email to a founder; a short, specific one that references the company or sector is preferred. That first message should have no attachments and should contain a call to action that is clear but low-pressure. Gmail holds the draft when available, and without it the user gets text to copy. These guidelines belong to the deal-sourcing skill in Anthropic's anthropics/financial-services repository.